**Your connectors** is a page on each person's own claude.ai account, at `claude.ai/customize/connectors/yours`. For Claude Tag, where Claude works in Slack, it controls which of that person's personal tools apply in two situations: one-to-one DMs with Claude, and the person's own tasks in a channel. The account holder is the one who changes it.